**Worked example: two teammates and a link card in the Claude mobile apps**

Two colleagues, Priya and Marco, are on a Claude Team plan. Priya uses the Claude app on an iPhone and Marco uses it on an Android phone. According to Anthropic's claude.com changelog, the mobile apps' quiz, translation, and link cards are generally available on Team, as well as on Free, Pro, and Max, in the latest app version. Both colleagues have that version installed.

Suppose that Claude answers each of them with a link card, a card that points to a website. The site's icon appears on it, and that icon is all the card has loaded. Neither the page itself nor the page's image was loaded. The words that they read on the card, its title and its text, come from Claude, the same arrangement as on the web.

Priya taps her card. The iPhone app asks her before it opens the link outside the app. Marco taps his, and the Android app also asks. If the link had gone to a site that Marco earlier chose to remember, it would have opened with no question, since remembered sites on Android open without asking.

Later, their Team admin decides to switch the cards off. The admin uses the same setting that governs the cards on the web, which on Team plans also turns off quiz, translation, and link cards in the iPhone and Android apps.